# Getting a stuck conversation moving again right away

When a conversation with a preserved-thinking model such as `claude-haiku-5-5` keeps returning a 400 about a thinking block "bound to a different conversation", two additions to the Claude API request end the errors. One is a beta header; the other, in the request body, has the API discard the invalid thinking.

```text
anthropic-beta: thinking-binding-controls-2026-08-01
```

```json
{"thinking": {"type": "adaptive", "block_binding": {"prefix_mismatch_behavior": "drop_block"}}}
```

With an SDK, the beta is passed through the beta Messages method. If the API goes on requesting the header, it didn't reach the API. The setting doing the work is `prefix_mismatch_behavior`, with the value `"drop_block"`.